Sensitivity tables for IRR (internal rate of return) and MOIC (multiple on invested capital) are built in Claude for Financial Services with `/returns`, which runs the returns-analysis skill. Questions about ARR cohorts, LTV/CAC, net retention and revenue quality go to `/unit-economics`, the unit-economics skill. Drafting a memo for the investment committee is triggered by `/ic-memo`, whose skill is ic-memo. Anthropic ships the three in the private-equity plugin of the anthropics/financial-services repository.